**Choosing a skill in the Saypage plugin**

The Saypage plugin in the Claude marketplace comes with several Instagram skills. Those shown on its listing include carousel-post, comment-replies, content-calendar, dm-writing, funnel-review and instagram-caption. This guide covers three common situations and the skill that fits each.

**If the week ahead has no plan, use content-calendar.** This skill plans the user's Instagram week. It works out how many posts the user can really make and sets the format and subject of each. Every post also gets a call to action, together with the Saypage page or automation that stands behind it. Daily stories are part of the plan as well.

**If the next post needs several slides, use carousel-post.** A carousel is a post that viewers swipe through slide by slide, and this skill plans and builds one. Its structure is a cover that makes people swipe, one point per slide, a summary worth saving and one ask. Before publishing, the skill checks each slide's crop with Saypage's post preview.

**If comments are waiting under the user's posts, use comment-replies.** The skill answers comments on the user's own Instagram posts. It fetches them, skips any that have already been answered, and sorts the remainder into categories such as keyword requests, buyers, questions, conversation, criticism and praise.

The three choices divide by task: content-calendar decides what will be posted, carousel-post builds one kind of post, and comment-replies handles the responses that posts receive.